`rows` is an option on a mod's `Input` that Claude Code 2.1.301 added. It gives a text field of several lines in the terminal, where Enter submits and either Shift+Enter or a backslash before Enter starts a new line. The release also expanded what a mod can draw above the question dialog. In VS Code and the desktop and mobile apps, a tree drawn there can hold Markdown and up to 48 rows, while the terminal keeps 12 plain rows.